**Q: When I read `enabled: true` from a Claude Code plugin settings file in bash, it's just text, so I compare it as a string, right? And what about numbers?**

A: Yes. The plugin-settings parsing reference in the plugin-dev toolkit extracts a boolean with `grep` and `sed`, then tests it with a string comparison. Numeric fields are extracted the same way, but they are validated with the regex `^[0-9]+$` before use in a numeric comparison such as `-gt`. In both snippets, `$FRONTMATTER` is the YAML between the `---` markers of `.claude/plugin-name.local.md`.

```bash
ENABLED=$(echo "$FRONTMATTER" | grep '^enabled:' | sed 's/enabled: *//')
if [[ "$ENABLED" == "true" ]]; then
  # Enabled
fi

MAX=$(echo "$FRONTMATTER" | grep '^max_value:' | sed 's/max_value: *//')
if [[ "$MAX" =~ ^[0-9]+$ ]]; then
  if [[ $MAX -gt 100 ]]; then
    # Too large
  fi
fi
```